July's memory cleanup for a landscape-photography coaching agent cost noticeably more than June's, though both runs covered thirty conversations with the same model. The developer had assumed that equal counts meant equal bills.

Count is only half of it. The cleanup is a dream, a research preview feature of Claude Managed Agents in which Claude reads a memory store and 1 to 100 past sessions and writes a reorganized store. Its cost scales roughly linearly with two things: the number of input sessions and the length of those sessions. July's conversations were long portfolio critiques, while June's were quick questions about lenses.

To forecast the next run, she should weigh both how many sessions go in and how long they are. Dreams are billed at standard API token rates for the selected model, and `usage` on the dream gives the exact totals.